After a company sets up Claude Enterprise for its staff, an administrator may want a view of how those people are using Claude. For a Claude Enterprise organization, that view is found inside claude.ai itself. Going to claude.ai/analytics opens it, and its name is the Analytics dashboard.